**Keeping a remote server's tools steady during a long chat**

Family historians using a genealogy assistant spend whole evenings in a single conversation, and the archive behind it occasionally reworks what its remote server offers. The developer has started writing a proxy whose only job is to freeze that offer.

The Claude API's MCP connector (beta), which links the Messages API to remote Model Context Protocol (MCP) servers, already covers this with tool list pinning, also in beta. An MCP server is free to change its tools at any moment. Under the `mcp-client-2026-09-15` or `mcp-client-2026-11-21` beta header, the API records the tool list that each server returns, and that list can be pinned, so a change at the archive doesn't alter what Claude receives partway through the conversation.

Send one of those two headers, whichever your platform accepts, then copy the recorded `tools` from the response's `mcp_tool_listing` block into the `tools` field of the server's `mcp_toolset`.